A dog groomer goes through the same shampoo every month. She wants to sign up for the supplier's monthly subscription, have her assistant pay for it automatically, and stop thinking about it.

Claude Duet can't make recurring payments with Link, Stripe's digital wallet, so it can't pay for the subscription that way. Link does handle single purchases. When the shampoo runs low, she can ask Claude Duet to reorder it. Claude Duet finds the item and asks for approval, she approves the Spend Request (Link's request for permission to pay) in the Link mobile app or at app.link.com, and Claude Duet pays with a one-time card that works only for that purchase. The next reorder needs her approval again.

Link is available only in Claude Duet, a research preview for Pro and Max plans in the US, and it requires a US payment method.